**Effects that skip the dialog and the classifier**

No dialog opens and no classifier is consulted when a Claude Code mod, a plugin built on a hooks module, performs its own effects. A person's mod could therefore execute the model's call ahead of the permission check. Blocking this until the call is allowed is done on a best-effort basis only; for a mod with harmful intent, the control is `allowManagedModsOnly`. The best-effort block comes from sec-default, the security default for organizations.